Selecting **Sessions** in the sidebar is how you open a session other than the one you just started in the browser console of a self-hosted Claude Managed Agents server. Pick the session you want from there, including one that an application started through the API. Your role sets the limit: administrators see all sessions, while the `developer` and `user` roles see those created under their own sign-in.